Moving a compacting agent off the Claude API without losing any model option for the compaction and preserved thinking beta is possible on two other platforms. The nine models in question are Claude Haiku 5.5, Claude Sonnet 5.5 and 5.6, Claude Opus 5.5 and 5.6, Claude Fable 5.1 and 5.2, and Claude Mythos 5.1 and 5.2. All of them have Messages API beta support on Claude Models on Google Cloud (Google managed) and on Microsoft Foundry (hosted on Anthropic). The Azure-hosted Foundry option has a shorter list.